Before renaming a function in his team's Kotlin payments service, a backend engineer wants Claude Code to be able to find every place that calls it and jump to where its types are declared. He asks what has to be set up first.

Anthropic's kotlin-lsp plugin for Claude Code covers this, under two conditions. The plugin must be enabled, and the `kotlin-lsp` executable must be on his `PATH`, the list of directories that the shell searches for commands. When both hold, Claude Code can use four features in Kotlin files: go-to-definition, find references, hover information, and diagnostics. Find references serves his search for callers, and go-to-definition serves his question about declarations.

The executable comes from the Kotlin LSP CLI, which he installs with:

```bash
brew install JetBrains/utils/kotlin-lsp
```